Keeping a Claude Managed Agents agent from changing shared reference files in a memory store (a public beta collection of persistent text documents) works differently by sandbox. In the cloud, the mount itself becomes read-only at the filesystem level. On a self-hosted sandbox, the block comes from the upload path and the worker's `write`/`edit` tools, which leaves `bash` able to modify the local copy. The setting is `"access": "read_only"` on the session's `memory_store` resource. Leaving `access` out selects `"read_write"`, under which creating, editing and deleting files are all allowed.